**Our accounting system blocks entries that don't balance, so I figure we can skip that check. Does Anthropic's journal-entry-prep skill agree?**

Not for manual entries. The journal-entry-prep skill in Anthropic's finance plugin defines an unbalanced entry as one where debits do not equal credits, and adds that the "system should prevent, but check manual entries." It describes two other posting mistakes in the same list of common errors. A wrong-sign error is a debit entered as a credit, or a credit entered as a debit. A wrong-account error means the entry was posted to an incorrect general ledger (GL) account, and the skill calls out similar account codes as the case to watch especially.